# Releasing an MCP server to the MCP Registry with a version tag

The MCP Registry, currently in preview (breaking changes or data resets may occur before general availability), can be published to automatically from GitHub Actions. Once a repository has a workflow at `.github/workflows/publish-mcp.yml` and any secrets it needs, a release takes two Git commands.

**1. Confirm the trigger.** The example workflow listens for pushed tags whose names start with `v`:

```yaml
on:
  push:
    tags: ["v*"] # Triggers on version tags like v1.0.0
```

**2. Create the tag and push it.**

```bash
git tag v1.0.0
git push origin v1.0.0
```

The first command creates the tag in your local clone. The second sends it to GitHub, and that push is what starts the workflow.

**3. Follow the run.** For a local server distributed through npm, the job works through four stages in order. It runs the tests, builds the package, publishes the package to npm, and finally publishes the server to the MCP Registry with `mcp-publisher`, the registry's command-line publishing tool. The registry steps are identical for every package type, so only the earlier package stages are specific to npm.

**4. Check the package if validation fails.** When the run reports "Package validation failed", look at two things. First, confirm that the package really reached its package registry, such as npm or PyPI. Second, confirm that the package contains the verification information that the MCP Registry requires. In the npm example, the npm publish step reads an `NPM_TOKEN` secret holding your npm token.